`timeout`, once set explicitly in the Anthropic Ruby SDK, applies to streams as well as to non-streaming requests. Any stream that runs longer than the value is ended, and this holds whether `timeout` was set on the client or in `request_options`. It measures how long the stream runs, whereas `stream_idle_timeout` measures time spent with no data.

```ruby
# Also ends any stream that runs longer than 20 seconds:
anthropic = Anthropic::Client.new(timeout: 20)
```